Priya runs infrastructure for a code-review product that serves Claude to client companies from Google Cloud. She tries to save her storage bucket with Anthropic using the Admin API key she made in the Claude Console, and the key can't do it.

She is setting up Enterprise Frontier Safeguards (EFS), a beta feature (Preview on Google Cloud) that keeps retained prompts and responses in her own Cloud Storage bucket. Registering an encryption key and saving buckets both go through the Admin API, but a Console Admin API key can't save buckets or keys. She needs to sign in with admin access through the `ant` CLI:

```bash
unset ANTHROPIC_API_KEY
ant auth login --profile admin --admin
export ANTHROPIC_AUTH_TOKEN=$(ant auth print-credentials \
  --profile admin --access-token)
```

These commands clear the API key variable, sign in under a profile named `admin`, and place the access token in `ANTHROPIC_AUTH_TOKEN`. The setup requires the Organization Admin role in the Anthropic organization.